Every `tool_use` block, meaning a tool request from Claude in the Messages API, needs a matching result, even when the Model Context Protocol (MCP) server rejected the call. For that reason the Python client in the 2026-07-28 MCP client tutorial answers such a call with an error-flagged result, shown below, and then proceeds to the remaining tool calls rather than abandoning the query. This path is taken in the `except` clause around `call_tool`, and the exception it catches is the Python MCP SDK's `MCPError`.

```python
{
    "type": "tool_result",
    "tool_use_id": tool_use.id,
    "content": f"Tool call {tool_use.name} failed: {error}",
    "is_error": True,
}
```